The Synapse.org connector, which lets Claude discover biomedical data on Synapse, is set up for Team and Enterprise plans by an Organization Owner. The owner navigates to Organization settings > Connectors and uses the Add button, which opens all available connectors for browsing. From that list, the owner finds Synapse.org and adds it for the team.